**Q: I'm new to single-agent-loop-kit and curious how the support-desk as-tool run sized up its baseline before actually running it. Did it just guess?**

It estimated from a probe, a small trial run. Before the session, the person ran tasks t08 and t09 once each at commit 0610370, under the variant name `probe`. The plan in `anthropics/single-agent-loop-kit`, audited on 2026-10-09, then estimated the baseline with:

```
estimate.py probe --tasks 17 --reps 2 --heavy 2
```

That covers 34 conversations, 17 tasks at two reps each. The heavy count of 2 stands for t09 and t12, the two tasks in which the customer gives a serial number. The plan attached a caution to the estimate: it rested on only two measured tasks.